**Q: Empty `workspace_ids` on `anthropic_beta_telemetry_destinations` means no filter, correct?**

No, an empty list matches nothing. In this data source of the Anthropic Terraform provider, `workspace_ids` returns only the telemetry destinations that cover at least one of the workspaces you list, identified by their `wrkspc_...` IDs. With no IDs in the list, no destination qualifies.

Two more rules apply to the argument. You can send at most 100 IDs, and they are sent as `workspace_ids[]`. The filter also ignores whether a destination is receiving deliveries: destinations in either state, enabled or disabled, can match.

```hcl
data "anthropic_beta_telemetry_destinations" "filtered" {
  workspace_ids = ["wrkspc_..."]
}
```